Athena Intelligence, a startup whose agents run on Claude, took on a global food and beverage company whose business units were being renamed, whose databases were being merged, and whose legacy systems were full of conflicting records. A prior AI platform had failed in the same environment because it needed clean, consistent data. In Anthropic's case study, Athena CEO Brendon Geils said: "Last year, we would say 'you need to clean your data first.'" He added: "Now, the agents are better than humans at handling messy data."